An organization has to be enrolled in Claude Managed Agents before the road trip planner quickstart can create its resources. A missing enrollment shows up during provisioning as a 404 from one of two endpoints, `/v1/environments` or `/v1/vaults`. The remedy is to request access for the org or move to a different org. The script that surfaces the error is `./agents/setup.sh`, in `managed-agents/roadtrip-planner` of Anthropic's claude-quickstarts repository.